**Recovering files you hid in the Claude Science app**

Files you hid in the standalone Claude Science app are skipped when projects are added to Claude. Getting them across means making them visible first, which works only while you can still open the app. The list of hidden files is under the project's **Files** at **Artifacts > Hidden**, where every file has its own menu with an **Unhide** option. After unhiding each one, quit the app and repeat the step of adding your work.